**Q: We have a list of provider numbers to check. What exactly does the NPI connector's verification tool confirm?**

`npi_verify_credentials` batch-validates NPIs, the 10-digit numbers used to look up providers, so it suits a list of them. The Healthcare MCP Tool Reference for the Prior Authorization Review Skill in Anthropic's anthropics/healthcare repository names two checks. The tool checks that each NPI's format is valid, and it confirms the NPI's registration status in NPPES. For more about a single provider, the NPI MCP connector offers `npi_lookup_provider`, which returns demographics, addresses, specialties and identifiers for one NPI number.